**Q: Switching models with `/model` is free, right? The conversation text doesn't change, so Claude Code should still read it from cache.**

No, identical text doesn't help here. Prompt caching lets Claude Code reuse context that was already processed instead of paying to process it again, but every model keeps a cache of its own. When you change models with `/model`, the next request goes through your whole conversation history without a single cache hit.

That turn is slower and more expensive than usual. It happens once, and afterwards the conversation is cached for the new model. If you know which model you want, choose it at the start of the session so the switch doesn't land on a long history mid-task.